Operations engineer Ren wants a panel showing the background jobs on an MCP server and has been tracking their IDs in a spreadsheet. The Model Context Protocol proposal SEP-1686 (Tasks, created 2025-10-20) provides `tasks/list`, a paginated request with an optional `cursor` in `params`.

```json
{
  "jsonrpc": "2.0",
  "id": 5,
  "method": "tasks/list",
  "params": {
    "cursor": "optional-cursor-value"
  }
}
```

The example result contains a `tasks` array and a `nextCursor`:

```json
{
  "tasks": [
    {
      "taskId": "786512e2-9e0d-44bd-8f29-789f320fe840",
      "status": "working",
      "keepAlive": 30000,
      "pollFrequency": 5000
    },
    {
      "taskId": "abc123-def456-ghi789",
      "status": "completed",
      "keepAlive": 60000
    }
  ],
  "nextCursor": "next-page-cursor"
}
```

Both entries show `taskId`, `status` and `keepAlive`, while only the `working` task includes `pollFrequency`. SEP-1686 is preserved as a record of the experimental feature in the `2025-11-25` specification, and the draft specification moves tasks into the `io.modelcontextprotocol/tasks` extension.